**A conversation about a write-only provisioning job**

Two engineers at a Claude Enterprise organization were sketching a job on the beta Claude Tag API, which manages Claude Tag in Slack.

**Mara:** The job creates Claude Tag Bundles and attaches them. I want its Enterprise Admin API key to have `write:claude_tag` and nothing else. How does it learn the new IDs without read access?

**Tomas:** From the responses. A change returns the resource it changed, even when the key has only the write scope. Creating a Bundle gives you its `id`, which starts with `capp_`, and attaching gives you a Bundle target with a `btgt_` ID.

**Mara:** And if we lose those values?

**Tomas:** That key can't look them up. Listing is a `GET`, and `write:claude_tag` grants only `POST` and `DELETE`. You'd need `read:claude_tag`, so save each `id` when it arrives. Do the same for credentials, which start with `apc_`, and domain entries, which start with `apr_`. They fill `{credential_id}` and `{domain_id}` in later paths, the way the first two fill `{bundle_id}` and `{target_id}`.

**Mara:** Since we have `DELETE`, the cleanup step can remove old Bundles.

**Tomas:** It can't. Deleting a Bundle is one of the tasks that stay in claude.ai.

**Mara:** What else needs a person?

**Tomas:** Among other things, connecting or disconnecting a Slack workspace or Enterprise Grid, editing the organization's Slack defaults on the **Slack** page in Claude Tag settings, managing Claude Tag spend limits, and changing any setting beyond the six the API handles.